**Swallowing every error in a food bank's pantry agent**

To stop crashes when sessions ended, a volunteer developer at a food bank changed the Go service to discard every error from its tool execution loop. Real failures in the inventory workflow now pass unnoticed.

The service uses the session tool runner of Claude Managed Agents, created with `client.Beta.Sessions.Events.NewToolRunner`, which executes allowed custom tool calls. The better filter lets exactly one error through, `anthropic.ErrSessionTerminated`, and fails on the rest:

```go
defer runner.Close()
for _, err := range runner.All() {
    if err != nil && !errors.Is(err, anthropic.ErrSessionTerminated) {
        panic(err)
    }
}
```

Ranging over `runner.All()` is how the runner is consumed. `errors.Is` picks out the terminated-session case so that it is tolerated, while any other non-nil error is treated as a failure. The deferred `runner.Close()` comes before the loop. Run this on the latest Go SDK, because an older runner can run a denied call.